If a tutorial lesson says one thing about prompting Claude and Anthropic's living reference says another, which one wins? The reference does. Anthropic tells readers to follow "Prompting best practices," the page that also holds tuning guidance for Claude's latest models, wherever the two disagree. The resource carrying this warning is the interactive prompt engineering tutorial on GitHub, `anthropics/prompt-eng-interactive-tutorial`, whose material was written for Claude 3 models.